**Q: I'm adding some internal utility code to the Anthropic C# SDK. `Anthropic.Helpers` is the general place for helper code, right?**

No, not for internal code. In the `anthropics/anthropic-sdk-csharp` repository, `Anthropic.Helpers` is the curated helper surface that users of the SDK import. It has public sub-namespaces too, such as `Anthropic.Helpers.Beta` for the tool runner. Because that namespace is what users see, the repository's contributor guide, CLAUDE.md, says new internal plumbing shouldn't be added directly to it.

Internal code has two other homes. Code used across the SDK goes in `Anthropic.Core`, and code serving a single feature goes in an internal sub-folder and sub-namespace next to that feature, as `Helpers/Fallbacks/*` does.